Hoping to shorten a settings file, a DevOps contractor considers one sweeping IPv6 range to stop permitted hostnames from resolving anywhere he dislikes. He reasons that IPv4 addresses have an IPv6 form, so one entry should cover both families. Anthropic Sandbox Runtime (srt) warns against this for `network.deniedResolvedAddresses`, the list of extra addresses and CIDR ranges that allowed hostnames must not resolve to. An IPv6 range broad enough to cover the IPv4-mapped block `::ffff:0:0/96`, such as `::/0`, matches IPv4 answers on some runtimes but not on others, so it cannot be relied on to deny IPv4. He should list the two families as separate entries, for example `10.0.0.0/8` for IPv4 beside `fc00::/7` for IPv6.